`maintenance` and `media-erasure` share the deletion work on Sealed Safety Data objects in an Amazon S3 bucket used for Enterprise Frontier Safeguards (EFS, in beta) customer-owned storage. Both are IAM roles that Anthropic acts through. `maintenance` can add delete markers to objects under `slab/`, `media/` and `slab-manifest/`, but it never removes an object version. `media-erasure` lists `media/` and permanently deletes object versions under that prefix, with no other ability.